Preparing before a meeting starts is one task that Claude can help with when it has access to a user's calendar events. Claude can check which meetings are coming up, resolve calendar invites and assist with the preparation itself. The Claude marketplace listing for the Wispr Flow integration names all three of these calendar abilities.